A Claude API key does not authenticate to the Compliance API; the `/v1/compliance/*` endpoints need a Compliance Access Key or an Admin API key. A request sent with a Claude API key fails authentication, just like one with a missing key or a key that is not recognized. All three are rejected before they reach the rate limiter, so none consumes quota.